**Repeated `$.ui.mount` calls share one module**

`$.ui.mount` draws a render site through a mod's `ui.render` hook, and a Claude Code mod test can call it more than once. All of those calls within one test use the same loaded module, so state carries over from one mount to the next. For a mod whose button increments and saves a counter, one press in a `terminal` mount followed by one press in a `desktop` mount leaves a saved count of 2.